**Where the details in an outside counsel status email come from**

A useful status request needs to know which matters qualify, where each one stands, what happened lately and how the department writes. Filtering and fields come from `matters/_log.yaml`. Posture and open questions are in `matters/[slug]/matter.md`, while recent events are in `matters/[slug]/history.md`. House directive style for outside counsel, signer name and email, and budget posture are drawn from `CLAUDE.md`. These paths are relative to `~/.claude/plugins/config/claude-for-legal/litigation-legal/`, and the skill that loads them is oc-status, in the litigation-legal plugin of Anthropic's claude-for-legal repository.